A repository's `.claude/skills` folder can hold plugins and mods, and Claude Code 2.1.335 (December 3, 2026) added support for cloud sessions to load them from there. The support came with a warning about hooks. A hook that uses `../` to reach outside its own plugin's folder fails in a cloud session, and that failure can block shell commands.